**Q: Setup and the first run of the Sentry triage Managed Agents quickstart both finished. How can I tell whether it really worked?**

The `CLAUDE.md` of the Sentry triage quickstart in anthropics/claude-quickstarts gives Claude three things to check, and you can check the same ones. First, read the `credential: validation status` line printed during setup with `./agents/setup.sh`. Second, look for any `session.error` from the run started by `uv run python run_now.py`. Third, inspect the downloaded report, which the agent writes as `TRIAGE_REPORT.md`. A validation status of `invalid` means the Sentry organization is rejecting the user-bound MCP OAuth token, through SSO enforcement or a similar policy.